**Q: My script parses mcpdo's JSON and looks for a `result` key, but there isn't one. Also, how do I turn off colors in the normal output?**

`mcpdo`, the experimental connection client that ships with the MCP Inspector, has two output formats. `--format json`, intended for scripts and agents, prints the pretty-printed payload directly with no `{ result }` envelope, so your script should read fields from the top level.

```bash
mcpdo @my-server tools/list --format json
```

`--format text` is the default and is human-readable. It applies ANSI styling when output is on a TTY, and you can switch that styling off by passing `--plain` or by setting `NO_COLOR`.